**I divide cost by tokens from Claude's analytics endpoints to get a blended rate, and it dropped sharply after we signed a Priority Tier commitment. Real savings?**

The drop comes at least partly from how the data is recorded. In the beta Usage and Cost Analytics API, requests under a Priority Tier commitment appear on `/v1/organizations/analytics/usage` with `service_tier: "priority"`, but they add zero token cost on `/v1/organizations/analytics/cost`. The commitment fee isn't in this data either. Your token count therefore includes that traffic while your cost figure doesn't.

Switching to the legacy `GET /v1/organizations/cost_report` won't fill the gap, because it also leaves out Priority Tier costs. Group usage by `service_tier` to separate the priority traffic, and use the invoice for what was billed.